You press `Ctrl+Enter` in Claude Code expecting your queued messages to go out immediately, but your draft simply joins the queue. On v2.1.275 or later, that happens in a terminal that doesn't report extended keys, where Claude Code receives an ordinary `Enter`. Press `Ctrl+X Ctrl+S` instead, which functions regardless of terminal. The two shortcuts do the same job because both are bound to a single action, named `chat:sendNow`, which delivers what you queued without waiting.